**Incident review: the prompt fix that never reached the lead agent**

*An illustrative scenario for Claude Managed Agents (beta), using a `multiagent` block of type `multiagent_20261001`. That type is not available on Amazon Bedrock.*

**Symptom.** A team improved the system prompt of its code reviewer, a predefined agent (one created earlier and listed by ID in the lead agent's `subagents.predefined_agents`). New sessions of the lead agent still delegated to the old reviewer.

**Cause.** A lead agent's configuration is snapshotted when the lead is created or updated. Each referenced agent is resolved to a version at that moment and stays pinned there. Editing the reviewer's definition left the lead's snapshot untouched.

**First attempt, no effect.** An engineer updated the lead agent but changed only its own system prompt. An update that doesn't send the `predefined_agents` list keeps the versions that are already pinned, so the old reviewer remained.

**Second attempt, rejected.** Another engineer had meanwhile built a replacement reviewer with its own `multiagent` block, hoping it could hand off linting to a helper. Listing that agent in the lead failed with a 400 validation error. Delegation goes one level deep, so no listed agent may have `multiagent` set. The rule is enforced on create and update requests alike.

**Resolution.** The team went back to the original reviewer, which has no `multiagent` block, and updated the lead so that `subagents.predefined_agents` referenced the newer version. An entry that names a version has this form:

```json
{ "type": "agent", "id": "agent_01J8XkN5uT3vHpLqRfWdY2", "version": 2 }
```

**Follow-up.** Agents listed in `workflows.predefined_agents` are pinned in the same way and obey the same one-level rule, so the team added that list to its release review.